**Minting keys for two services: one only reports on Claude Enterprise groups, the other edits them. Which scopes does each need?**

Give the reporting service an Enterprise Admin API key with `read:rbac_groups`. That scope covers fetching a group and listing its members. The editing service needs `write:rbac_groups`, which is required to create, rename or delete a group and to add or remove members. All of these endpoints sit under `/v1/organizations/rbac_groups` on `https://api.anthropic.com`, and the split follows the HTTP method: `GET` needs the read scope, while `POST` and `DELETE` need the write scope. A key with the read-only `read:org_audit` scope can also call the `GET` endpoints. The group endpoints exist only for Claude Enterprise (claude.ai) organizations, not for Claude Console organizations.